`FileSource` is the Deepgram Python SDK type that annotates the audio payload in the Claude Cookbook's Deepgram notebook (published April 10, 2024). The payload is a dictionary whose `"buffer"` key holds the audio bytes. The notebook gets those bytes itself by calling `requests.get` with `timeout=60` on `AUDIO_FILE_URL`, the recording's address. Inside its `main()` function, any status code other than 200 prints "Failed to download audio file" and returns.

```python
response = requests.get(AUDIO_FILE_URL, timeout=60)
if response.status_code == 200:
    buffer_data = response.content
else:
    print("Failed to download audio file")
    return

payload: FileSource = {
    "buffer": buffer_data,
}
```